**What problem are Anthropic and Rogo saying long-running agents address for finance analysts?**

Their webinar, "Building Long-Running Agents for Finance with Rogo and Claude", opens on two pressures. The first comes during earnings season, when an analyst covering around 20 companies can't attend every call. The second is that much of the remaining work is manual and repetitive. The webinar's description offers two examples of it: coordinating across several parties, and entering the same data again and again. Against that background, Anthropic and Rogo discuss long-running, event-based agents, which run in the background, wake up when something happens and move work along with nobody prompting them.